Which of Anthropic's roles puts data into the bucket, and which one only fetches it? A developer on a Claude-based farm-equipment support chat needs that answer to label a diagram for new teammates.

The bucket is the team's Amazon S3 destination for customer-owned storage, a feature of Enterprise Frontier Safeguards (EFS, in beta) on Claude Platform that holds a workspace's Sealed Safety Data in the customer's own cloud account. Two IAM roles answer the question.

The role whose name ends in `ingest` is the writer. It writes Sealed Safety Data under `slab/` and `media/`, and it holds `kms:GenerateDataKey` and `kms:Decrypt` on the bucket's KMS key.

The role ending in `read` is the reader. It reads under `slab/`, `media/` and `slab-manifest/` and lists those three prefixes. Its only permission on the key is `kms:Decrypt`.